The **Deleting** label in the Claude Console means Anthropic is finishing a delete of a storage destination in Enterprise Frontier Safeguards (beta), and you can't use that destination. For a customer-owned Amazon S3 bucket, the Admin API expresses this state through two fields. `status.type` is `draining`, and `removal_started`, which becomes `true` once a delete has begun, is `true`.